**Background command time limit in Claude Code**

The background command time limit was narrowed in Claude Code 2.1.288, released October 2, 2026, so that it applied only in unattended sessions. Those are sessions run with `-p`, through the Agent SDK, in CI, or in the cloud. Sessions in the terminal, the desktop app and VS Code were left with no limit on background commands.